A procurement analyst at a retail chain copies a setup checklist from a sister company. It says to create "Premium" and "Standard" directory groups, but those names appear nowhere in her own Claude admin settings.

Seat types in Claude depend on the plan. The Team plan and the seat-based Enterprise plan use Premium and Standard. The usage-based Enterprise plan with two seat types uses Chat and Chat + Claude Code. The usage-based Enterprise plan with a single seat type has just one, called Enterprise.

Her company is on the usage-based Enterprise plan with two seat types, so any seat groups in its Identity Provider (IdP) should correspond to Chat and Chat + Claude Code. Mapping groups to seat types is optional. On the single-seat Enterprise plan, seat type mapping does not apply at all.